**What is the CLA.md file in the claude-for-financial-advisors repo?**

CLA.md in Anthropic's GitHub repository anthropics/claude-for-financial-advisors is a contributor agreement. Its title is Individual Contributor License Agreement ("Agreement") v2.2, and it applies to the Claude for Financial Advisors project, a plugin that gives financial advisors ready-to-run workflows for Claude Cowork. The agreement names Anthropic, PBC as the owner and manager of the project and refers to it throughout as the "Company." The repository's README describes the project as a reference implementation that is not actively maintained or monitored and is not accepting contributions.